**`keepalive_timeout_ms` and `keepalive_interval_ms`**

`keepalive_timeout_ms` and `keepalive_interval_ms` are two settings named in the RTMS Bot guide of the partner-built Zoom plugin. The guide's bot for Real-Time Media Streams (RTMS) sends keep-alive pings over its WebSocket connection to Zoom. When the connection closes with "Keep-alive timeout", the guide ties each setting to a different cause. For network congestion, it recommends increasing `keepalive_timeout_ms`. For an overloaded server, it recommends increasing `keepalive_interval_ms`.